**Identifying the project a removed document came from**

When a document disappears from a Claude project, the Compliance API activity feed can show which project held it, but not what the document was called. The project appears as a prefixed ID like "claude_proj_01HX..." in `claude_project_id`. The name is gone: `filename` is deprecated on this record, is never filled in anymore, and no lookup recovers the name of a deleted document. The activity in question, listed by `GET /v1/compliance/activities`, has the type `claude_project_document_deleted` and the object name `ClaudeProjectDocumentDeleted`.